**`fork_session()` plus `resume`: independent branches**

`fork_session()` combined with the `resume` option of `ClaudeAgentOptions` lets a user branch a conversation and carry on without touching the original. This applies to the Python Claude Agent SDK from `claude-agent-sdk` v0.1.51. Once the fork has been resumed, the source session is unchanged, and `list_sessions()` returns the source and the fork as separate rows, each with its own history.

```python
for s in list_sessions(directory=DEMO_DIR):
    marker = "(fork)" if s.session_id == fork.session_id else " "
    print(f"{marker} {s.session_id[:8]} {s.custom_title or s.summary[:50]}")
```

`fork` is the value the fork call returned, and `DEMO_DIR` is the project directory.